**I copied `claude-mythos-5-1` from our Claude API config into our Amazon Bedrock setup. That should be the right ID for Claude Mythos 5.1 there too, shouldn't it?**

It isn't. The unprefixed `claude-mythos-5-1` is the Claude API ID, and Bedrock identifies Claude Mythos 5.1 with prefixed values. There are two, so check which Bedrock option you're calling:

| Platform | Model ID |
| :---- | :---- |
| Amazon Bedrock | `anthropic.claude-mythos-5-1` |
| Amazon Bedrock (bedrock-runtime) | `global.anthropic.claude-mythos-5-1` |

The bedrock-runtime ID is the Amazon Bedrock ID with `global.` added to the front. Claude Mythos 5.1 also requires that your organization be verified through one of Anthropic's verification programs.